**Short version please: how may I omit thinking blocks when resending a Claude API conversation?**

Three ways are allowed under preserved thinking, the mechanism that verifies thinking blocks you send back. Picture thinking blocks A, B, C and D in the order they were produced:

- Remove from the start, oldest first: send C and D.
- Remove from the end: send A and B.
- Remove every one: send none.

In each case the blocks you keep must form an unbroken run of the original sequence, so A and D alone does not qualify. Thinking blocks that sit together in a turn with no other block between them are kept or dropped as a group. One more limit applies: an assistant turn whose `tool_use` is still waiting for its `tool_result` should keep its thinking.